`maxTokens` in the Java and PHP SDKs, `MaxTokens` in C# and Go, and `max_tokens` in the Messages API name the same setting, and it needs a second look when code moves from Claude Opus 4.6 or earlier to Claude Fable 5.2. The same text can take more tokens on the newer model, so the order of work matters:

```text
1. Recount your prompts.
2. Revisit max_tokens.
3. Revisit any compaction triggers.
```

Counts recorded on the older Opus model may be too low to base these settings on.